**Open in**

**Open in** is an item in a session's **⋯** menu in the Claude Desktop Code tab, where a session is one conversation with Claude Code. The menu is found after the session title or on the session's row in the sidebar. After selecting **Open in**, you choose an installed editor or your file manager, and the session's folder opens in that app.